Ji-ho Ong maintains a translation tool for game studios and wants to try an experimental Claude capability. He pasted its name straight from the feature's documentation and compared it character by character, yet the request still comes back with status `400`.

Spelling is only one of two causes. The Claude API returns a `400` error for an invalid name in the `anthropic-beta` header, the header that enables beta features, and it returns a `400` as well when the name is a beta that the calling organization doesn't have access to. The status code alone doesn't separate the two cases.

Since Ji-ho has confirmed that his string matches the documented name, missing access for his organization is the explanation to consider next. Retyping the name won't change that. He can remove that beta name from the header and send the request without it.